**`ProbeUnderVerifyPrefix` compared with `anthropic-efs-transcripts-check`**

`ProbeUnderVerifyPrefix` is the verify role's statement for probes (test objects) under `verify/*` and `safeguards-data/verify/*`. `anthropic-efs-transcripts-check` is the source identity (`aws:SourceIdentity` value) that lets the transcripts role probe `transcripts/test-setup/*` and no other prefix. These are the two places where the Amazon S3 Terraform setup file for Enterprise Frontier Safeguards (EFS) grants setup probes. They differ on reads: verify has `s3:GetObject` and `s3:GetObjectVersion`, whereas the transcripts check may write its probe, list the versions and delete it. The published file is a review copy.